**Branch protection and Claude Code cloud scheduled tasks**

Branch protection rules and rulesets on GitHub are the way to control which branches a Claude Code cloud scheduled task run can push to. A cloud scheduled task, formerly called a routine, is a research-preview feature that runs a saved prompt against a repository on Anthropic's infrastructure. GitHub enforces the rules against the GitHub access you connected. As a result, a rule that your connected access is allowed to bypass will not block the run's push.